**On-call runbook: organization webhook events go missing in a CMEK organization**

*Applies to:* Claude Platform organizations whose Default Workspace has a customer-managed encryption key (CMEK), meaning a key the organization supplies, and that use organization webhooks (beta).

*Symptom:* An organization webhook endpoint that normally receives events has gone quiet.

*Check first:* Find out whether Anthropic can currently use the Default Workspace's key. While it can't, organization webhook endpoints that depend on that key lose their events. CMEK doesn't turn the feature off: organization webhooks stay available on the Claude API.

*Which endpoint fields use the key:* When the Default Workspace uses a key, that key encrypts three fields of an endpoint: the name, the description, and the signing secret. Every other field, including the endpoint URL and the event types, is encrypted with Anthropic's key.

*What doesn't rely on your key:* The Activity Feed, audit logs, and telemetry network traffic such as OpenTelemetry are kept under Anthropic's key. The purpose is to let you maintain compliance even if your key can't be used.

*OpenTelemetry configuration:* The settings of an OpenTelemetry destination, including its name, endpoint URLs, and request headers, are also encrypted with Anthropic's key and not with yours.

*For the incident record:* Note when the Default Workspace's key became unusable and when it became usable again, and list the organization webhook endpoints that depend on it. Treat events for those endpoints during that window as lost.